**Cross-account roles and per-developer AWS costs on the Claude apps gateway**

An administrator of the Claude apps gateway may need an upstream to use a role from a different AWS account, or may want AWS costs attributed to each developer. For `mantle` upstreams, both needs were addressed on November 4, 2026, in the Claude Code 2.1.318 release. The option that this version added to those upstreams is named `assume_role`.